**Commit and pull request rules in the `backend-conventions` skill**

The sample `backend-conventions` skill in the GitHub repository anthropics/terraform-provider-anthropic closes its `SKILL.md` file with two lines about commits and pull requests (PRs):

```markdown
- Commits follow Conventional Commits; one logical change per PR.
See CHECKLIST.md before opening a pull request.
```

The first line tells the agent that commits follow Conventional Commits and that each pull request contains one logical change. The second directs the agent to another file, `CHECKLIST.md`, which it is to see before it opens a pull request. The skill is part of the repository's `coding-agent` example for Claude Managed Agents.